Two attempts are required before Claude may show a clinic student a model rule statement or application paragraph, and the example is limited to the part of the memo where the student is stuck. Up to then, the student frames the issues, states researched rules and applies them, getting feedback and leading questions but no framework or scaffold content. A record of right and wrong answers lets the supervisor follow progress. The `memo` skill in Anthropic's Claude for Law School Clinics (legal-clinic) plugin names this mode the `teach` posture.